Players find a chess-coaching service in two ways: some through its connector, others through its own app. The developer wants both groups to get in with the Claude account they already have, and eventually wants that open to everyone.

Signing in with Claude, powered by Claude Platform OAuth, lets users sign up for and log in to a product with their Claude account. The work starts with setting up the OAuth app, the product's registration with Anthropic, for sign-in. From there the service has two entry points: people sign up from the connector, or they sign in from the product itself. Opening the app to any Claude user takes a further step, which is publishing it for review.

Claude Platform OAuth is a Beta Service and might not be suitable for production use.